Claude Managed Agents, the hosted agent harness in which Anthropic runs the agent loop, tool execution and a sandboxed Linux container, is not eligible for Zero Data Retention or for a HIPAA BAA. The reason is that the service is stateful by design. Sessions, which are running agent instances, can still be deleted at any time, and so can files.